**Two `auth.claude.com` addresses appear at the start of Linked billing. Which is for my server and which is for the browser?**

Your server calls `https://auth.claude.com/v1/oauth/par`, and the browser visits `https://auth.claude.com/oauth/authorize`.

First, the back end POSTs a pushed authorization request to the `/v1/oauth/par` address. This passes the approval's details from your back end instead of through the browser. The response contains a `request_uri`. Second, the back end redirects the browser to `/oauth/authorize` with your `client_id` and that `request_uri`. In Python, where `response` is the result of the POST and `CLIENT_ID` is your app's client ID:

```python
from urllib.parse import urlencode

query = {"client_id": CLIENT_ID, "request_uri": response.json()["request_uri"]}
approval_url = f"https://auth.claude.com/oauth/authorize?{urlencode(query)}"
```

Linked billing belongs to the Claude Platform OAuth beta, so endpoints and parameters can change.